Ingrid, a backend engineer, uses Claude Code through a third-party provider with several MCP servers connected, including one for her database. In long sessions, calls to those tools get shaky after a compaction, the point where Claude Code condenses the earlier conversation. Her workaround is a pasted reminder listing the tools used so far.

Updating addresses this more directly. Claude Code 2.1.337 (December 4, 2026) improved MCP tool calls after compaction: Claude now knows which tools it had loaded and can load them again. The improvement applied to sessions on third-party providers, and to sessions with telemetry or feature flags turned off.

Ingrid's setup matches the first condition, and a teammate who has telemetry switched off matches the second. Both can run `claude --version` to see whether their installation is 2.1.337 or later.